Four common LinkedIn goals each have a matching guided workflow built into the Taplio plugin for Claude. To get a full week of content drafted and scheduled, the workflow is "Plan your week." For a review of what worked this month and what to do next, it is "Performance debrief." Turning an idea into a queued draft in a single exchange is the job of "Post now." Drawing inspiration from the database that Taplio says holds 5M+ viral posts falls under "Build a series."